**How do I tell the Claude API which workspace's service accounts I want? Query string?**

The workspace goes in the URL path, not the query string. The beta List Service Account Workspace Members endpoint has one path parameter, `workspace_id`, a string holding the ID of the workspace:

```
GET /v1/organizations/workspaces/{workspace_id}/service_accounts
```

The query parameters, `limit` and `page`, are both optional and control pagination only. Make sure that the ID refers to a workspace that is not archived, because archived workspaces return 400. The request must be authenticated with an OAuth access token that has the `org:admin` scope; Admin API keys are not accepted.